After cloning a teammate's repository, Arjun runs its testing helper with `claude -p`, and the helper has none of the tools from the server written into its file. He trusted the parent folder, where all his projects live, long ago, so he expected it to work.

Claude Code requires trust for inline MCP servers, meaning servers defined directly in a subagent's `mcpServers` field. When the agent file is in a project's `.claude/agents/` directory, or in the `.claude/agents/` of an `--add-dir` directory, the server loads only after the user trusts the folder that file came from.

Two things Arjun relied on don't count: a parent folder's trust, and the automatic trust that a `-p` or SDK session gets for hooks in settings files. He needs to trust the repository folder itself. Before v2.1.238, Claude Code loaded these servers without checking trust.